Netlify Skills activates automatically once it is installed. When a user is working on a Netlify project in Claude Code, the plugin's skills, which are references on parts of the Netlify platform, come into play on their own. The user asks Claude for help with any Netlify feature, and Claude draws on the skill that is relevant to that request.